A logistics company reaches Claude Opus 4.5 through several clouds for its shipment-tracking assistant. The platform lead has put one shutdown date on the team calendar for all of them and wants to check that this is right.

It is right for some. The January 22, 2027 retirement date for `claude-opus-4-5-20251101` applies on the Claude API, on Claude Models on Google Cloud (Anthropic managed), and on Claude Platform on AWS. After retirement, requests to the model fail.

Amazon Bedrock and Claude Models on Google Cloud (Google managed) are partner-operated platforms, and they set their own retirement dates. For traffic on either, the lead should look up Claude Opus 4.5 in that platform's model table and add a separate calendar entry. The two Google Cloud offerings have similar names, so he should confirm whether his deployment is Anthropic managed or Google managed.